**I assumed the Activity Feed logs Claude Tag edits from claude.ai differently from the ones my scripts make. Do I need two separate queries and two parsers?**

No, one query is enough. A Claude Tag change produces the same Activity Feed events whether someone makes it in claude.ai or your script makes it through the Claude Tag API, which is in beta and limited to Claude Enterprise organizations. Query the Activity Feed once and you find changes from both places.

Allow for a small number of exceptions, where the recorded events depend on where the change was made. Replacing a secret is one of them.